A florist chain's order-writing tool can no longer renew its Claude credentials, and the vendor's on-call engineer has the unlink button in view. The response says only `invalid_grant`.

The vendor bills the chain through Linked billing in Claude Platform OAuth, a Beta Service. `invalid_grant` on a refresh means that the refresh token can't be used now, and the response doesn't say why. The engineer should stop refreshing that customer and rule out two causes before linking anyone again:

1. The customer's organization is suspended. Anthropic support, or the vendor's Anthropic account team if it has one, can confirm this. Don't unlink, and keep the refresh token, which works again after the suspension ends.
2. Something on the vendor's side, such as an archived workspace. Look for this when every customer's refresh got `invalid_grant` at the same time.

Otherwise, the chain needs to be linked again.